**If I delete a Claude Managed Agents session, does that only remove the entry from my list? I'd like to go through its events later.**

It removes much more than the list entry. Deleting a Managed Agents session is permanent, and four things go at once: the session, its event history, its container (the isolated compute instance where the agent's tools execute) and its checkpoints. With the `ant` CLI, the command is:

```sh
ant beta:sessions delete --session-id "$SID"
```

Since you want to review the events later, don't delete the session yet. The other way to retire it is `ant beta:sessions archive --session-id "$SID"`, which makes the session read-only. Archiving can't be reversed either.